To tell Claude which Skill a Messages API request should have, supply two mandatory values, the Skill's `type` and its `skill_id`. To hold it at a particular version, add `version`, which may otherwise be left out. These fields form one item in the `skills` list under `container`, the parameter used for Agent Skills (capability folders that also require the code execution tool). This Python SDK argument omits the optional field:

```python
container={"skills": [{"type": "anthropic", "skill_id": "xlsx"}]}
```